The `financial-statements` skill in the finance plugin of Anthropic's knowledge-work-plugins GitHub repository gives a definition of cash equivalents among its GAAP notes on the cash flow statement (ASC 230 / IAS 7). It reads: "short-term, highly liquid investments with original maturities of 3 months or less". The test refers to the investment's original maturity, and the investment must also be short-term and highly liquid.